Letting Claude operate a browser takes just one entry in the `tools` list, even though every action appears to the model as a separate tool with its own name, such as `navigate`, `read_page` or `left_click`. Carrying out those calls falls to a driver, which performs them in a browser. This arrangement is Claude's browser toolset, identified as `browser_toolset_20260801` and demonstrated by the Browser Toolset Quickstart in the anthropics/claude-quickstarts repository.